`routes` alone makes up the smallest configuration of `mcp-proxy` in the Claude Enterprise MCP tunnel stack. It has no default value, so the operator always supplies it: a map in which each route name points to an address of the form `scheme://host:port`. The address carries no path. The other proxy fields are optional, but only recognized keys may appear, because an unrecognized key in the configuration stops the proxy from starting.